Needing any beta feature changes the route that a batch takes from Java to the Claude API. Take a nightly job that sends Messages API requests as an asynchronous Message Batch and wants the 300,000 `max_tokens` cap from the `output-300k-2026-03-24` beta, which is limited to supported models and unavailable on Claude Opus 5.6 and Claude Sonnet 5.6. The ordinary `client.messages().batches()` is not the path for that job; the Claude Java SDK sends it through `client.beta().messages().batches()`.

```java
BetaMessageBatch batch = client.beta().messages().batches().create(params);
```

The `params` value is a beta-package `BatchCreateParams` built with `.addBeta(...)`.